Dext is described in its Claude marketplace listing as a bookkeeping automation platform. The listing puts its user base at 12,000+ accounting and bookkeeping firms. That description appears on the page for the Dext connector, the read-only integration that brings a firm's practice data from the platform into Claude.